The exception for an unrecorded certificate authority (CA) in a Claude Enterprise MCP tunnel check holds only when all of these are true:

- A case for an additional CA applies: a failed or unfinished replacement, a lost CA, an install printing nothing or a fingerprint missing from **Certificates**, or a return to the old CA.
- A running proxy might still serve that CA.
- Its fingerprint isn't in your records.

Such a CA, whether old or new, then accounts for one certificate in the Owner's comparison.